The Zocdoc plugin for Claude takes a user from a request for care to a booked appointment. According to its marketplace listing, the user starts by sharing what they are looking for and then explores in-network doctors who accept new patients. From there the user compares ratings from real patients, sees which appointments are open, and books one, all without leaving the chat.